Buybacks, dividends, shareholder yield and capital deployment are the four topics that one skill of the Daloopa plugin for Claude takes up, in what the plugin's listing calls a deep dive. A person looking for that analysis among Daloopa's six skills in the Claude marketplace finds it under the name `capital-allocation`, listed after `build-model` and `bull-bear`.